**`write`, `edit` and `bash` in a read-only memory directory**

`write` and `edit` are file tools that an agent uses on memories in a Claude Managed Agents self-hosted sandbox (beta). Inside the directory of a memory store attached with `access: "read_only"`, both refuse to change files. `bash` is treated differently: its commands are not blocked from changing those files locally. Whatever `bash` alters there remains in the sandbox, since the worker uploads nothing from a read-only store.